**Q: We're on Bedrock. A colleague says that changing effort partway through a Claude Code session keeps the prompt cache. Is she right?**

She is, with one condition. Claude Code 2.1.347 improved `/effort` and `ultrathink` on Bedrock, Google Cloud and the Claude apps gateway, and with newer models, changing effort keeps the prompt cache. Anthropic's changelog entry says "newer models" without listing the versions, so don't assume that it holds for an older model.

The other half of the improvement concerns `ultrathink`: on those three platforms, with newer models, `ultrathink` runs its turn at the xhigh effort level.